"Give AI the context and goals it needs" is a part of the beta Claude Academy course AI Fluency for Scientists. It starts from the observation that AIs tend to give generic answers unless they have context about your work. It shows what an AI needs to know to be helpful and how to make that context persist between sessions. Learners end up with an AI that already knows their research, methods and goals, plus five experiments to try with it.